**Skills listed for Dx Xaf**

Dx Xaf, the Claude marketplace plugin for DevExpress XAF (eXpressApp Framework), lists skills whose names share the prefix `devexpress-xaf-`. The listed skills include these six:

- `devexpress-xaf-appearance`
- `devexpress-xaf-application-model`
- `devexpress-xaf-business-logic`
- `devexpress-xaf-business-logic-xpo`
- `devexpress-xaf-business-model`
- `devexpress-xaf-controllers`

Each name appears in the plugin's "What's included" list together with a short description of the XAF topic that the skill handles.